**Advisor-only agent, no subagents. I disabled `inline_agents` while migrating and got a 400. What's the fix?**

Disable `subagents` as a whole. Claude Managed Agents (beta) rejects a request with a 400 error when it turns off `subagents.inline_agents`, the setting that lets the agent define its own subagents, while listing no agents. For an agent that has an advisor model and no subagents, the way to keep delegation off when moving from `coordinator` to `multiagent_20261001` is this:

```json
{
  "multiagent": {
    "type": "multiagent_20261001",
    "subagents": { "type": "disabled" },
    "advisor": { "type": "enabled", "model": "claude-opus-5-6" }
  }
}
```

This block omits `workflows`, so workflow runs default to enabled. Add `"workflows": {"type": "disabled"}` if the agent should do all the work itself.